**`parentSettingsBehavior: "merge"`**

`parentSettingsBehavior` is the third key in the managed settings file that points Claude Code at a Claude apps gateway, the self-hosted service between Claude Code clients and a model provider. Set to `"merge"`, it lets Claude Desktop deliver the gateway's egress allowlist to the Claude Code sessions that Claude Desktop launches. It sits beside the two login keys:

```json
{
  "forceLoginMethod": "gateway",
  "forceLoginGatewayUrl": "https://claude-gateway.internal.example.com",
  "parentSettingsBehavior": "merge"
}
```